**Troubleshooting: Claude Sonnet 5 code after switching to Claude Sonnet 5.5**

These entries cover requests that were written for Claude Sonnet 5 and now run against `claude-sonnet-5-5`.

*Symptom: a request that forces a tool call returns a 400 error.*
Inspect the type of `tool_choice`. The types `any` and `tool` are forced tool use, and Claude Sonnet 5.5 returns a 400 error for both. Stop sending those two types to this model.

*Symptom: the computer use tool isn't accepted.*
Check the tool version and the platform together. On the Claude API and on Claude Models on Google Cloud (Google managed), Claude Sonnet 5.5 doesn't take the earlier `computer_20251124` tool.

*Symptom: the advisor tool refuses the configured advisor model.*
When the request runs on Claude Sonnet 5.5, the advisor tool rejects three models as advisors: Claude Opus 4.8, Claude Opus 4.7, and Claude Sonnet 5. A configuration that names one of them needs a different advisor.

*Symptom: a conversation replayed from another account succeeds, but the model didn't receive its earlier thinking.*
Thinking blocks are the `thinking` content that a response carries and that a later request can send back. Those produced by Claude Sonnet 5.5 are tied to the model and the conversation. They also work only in the account that produced them, or in an account linked to it. If any other account sends one, the API removes the block before the model sees it and the request still succeeds, so a successful response doesn't show that the block was used. Continue the conversation from the producing account or a linked one. Blocks from earlier models aren't subject to this account rule.